A research lab manager is planning what her agent should find when a session starts: an uploaded spreadsheet, the group's analysis code, and a store of memory for the agent to use. She wants to know which kinds of material a deployment can attach.

The `anthropic_beta_deployment` resource of the Anthropic Terraform provider, which manages a Claude Managed Agents deployment as code, has a `resources` attribute for this. It offers three optional nested attributes.

`file` points to a previously uploaded file by its `file_id` and mounts it in the container. `github_repository` names a GitHub repository by `url`, to be cloned and mounted. `memory_store` mounts a memory store identified by `memory_store_id`, which must belong to the caller's organization and workspace. Her spreadsheet, code and memory store match these three in that order.